At a small catering business, the office manager answered a wedding inquiry twenty minutes ago. She wonders whether Claude, working through new leads, will prepare a second answer to the same couple.

Under the speed-to-lead skill in Anthropic's Small Business plugin, Claude is told to check the thread itself. Replying to everything that the skill's own log shows as unanswered is named as the bad approach. If anyone from the business has already replied, the instruction is to leave the inquiry alone and note it in the digest, the summary of inquiries and drafts that the owner reviews.

The skill's gotchas file calls this failure "replying underneath a human" and gives two reasons to avoid it. An automated reply landing below a colleague's answer looks disorganized to the prospect, and it undermines the person who actually handled the inquiry.